Anthropic's example legal summarization prompt, sent to Claude Opus 5.6 from Python, lists the details to extract joined by newlines. It requests bullet points under an XML header per section, sets "Not specified" for missing information, forbids a preamble, and ends with the document. Here `details_to_extract` is a list of strings and `text` is the agreement.

```python
details_to_extract_str = "\n".join(details_to_extract)

prompt = f"""Summarize the following sublease agreement. Focus on these key aspects:

{details_to_extract_str}

Provide the summary in bullet points nested within the XML header for each section. For example:

<parties involved>
- Sublessor: [Name]
// Add more details as needed
</parties involved>

If any information is not explicitly stated in the document, note it as "Not specified". Do not preamble.

Sublease agreement text:
{text}
"""
```